If a Docker Compose stack for self-hosted Claude Managed Agents ignores the file list that you put in `.env` to enable the egress gateway proxy, look in your shell for a `COMPOSE_FILE` variable, which takes priority and has to be unset. That same list in `.env` should name every additional Compose file you rely on. Leave `compose.config.yaml` without an `egress` section too: apart from the allowed hostnames, the server's `egress` settings come from `docker-compose.egress.yml`.